# Tabletop exercise: the wrong account nearly connects

This hypothetical scenario walks through the permission screen of a connector that supports sign-up with Claude (a Beta Service, so details can change). The permission screen is the page where a person allows an OAuth client, such as Claude, to access their account with the product.

**Setup.** Someone emails Marco a sign-in link that logs his browser in to an account that isn't his. Marco later adds the connector in Claude.

**What can Marco see?** The screen must show the client's name, the host of the client's `redirect_uri`, and the email address of the product account. An unfamiliar address is his chance to notice the trick.

**What if the link takes effect after the screen loads?** The screen names Marco's account, but the session now belongs to another one. The allow form contains the ID of the displayed account, and the server compares it with the account logged in to this browser's session when the form arrives. The IDs differ, so the server doesn't continue. It shows the login page, or it shows the screen again for the account that is now logged in.

**Can another site submit or embed the approval?** The allow button is a `POST` form under the product's cross-site request forgery (CSRF) protection, with a token tied to the session. Other sites must also be blocked from showing the screen in a frame.

**What leaves the server after a valid approval?** The server redirects to the `redirect_uri` from Claude's request, with its own authorization code and Claude's `state`. Any redirect after the form uses status 302 or 303. A 307 would pass the form's contents on to the client.